A city recycling service lets its resident-help agent view pickup routes, while editing routes is a permission reserved for others. Can the agent get that permission just by asking for it?

The scope test for workload authorization grants answers this. Grants are the beta feature through which a self-hosted Claude Managed Agents server gets an agent's OAuth access token. The developer makes a test vault whose `wag` credential adds only an existing scope that the agent can't have, then runs the allowed agent with it and asks for the MCP tool.

For that session ID, the servers' logs should show `cause` as `grant_refused` and `answer` as `invalid_scope`. One alternative exists. If the logs don't show that, the test passes only when the administrator confirms that they issued the token without that scope.